**Why life sciences AI adoption starts with careful pilots**

Anthropic's "Enterprise AI Transformation Guide for Life Sciences" makes "Launch a pilot" its second step. The guide holds that a good pilot does two things at once: it delivers quick wins and it builds capability inside the organization. Three instructions follow. Organizations should choose projects carefully, show cross-functional potential, and learn rigorously from every experiment.

Choosing carefully means answering to two sets of goals. The guide says that AI adoption in life sciences begins with pilots aligned to both business objectives and scientific priorities. The aim is to locate the places where AI delivers the most value while the risk to patient safety and compliance stays low.

This concern with risk separates the field from others. Some industries accept the motto "move fast and break things", but the guide argues that life sciences demands a measured approach instead. Its reasoning is about sequence: an organization that begins with lower-risk, high-value applications builds capability and trust, and it does so before taking on more complex scientific decision support.

The guide puts this principle into practice by naming three strong first projects:

1. Scientific documentation and regulatory report generation
2. Research synthesis and literature review
3. Clinical trial protocol analysis

Each comes with its own argument for being a sound place to start. The guide says documentation work speeds existing workflows without altering scientific judgment, literature review stays assistive and fully reviewable, and protocol analysis has a human validating every finding.